**How to Open a Pull Request in One Step with the Commit Commands Plugin**

The Commit Commands plugin from the Claude marketplace on claude.com can take work from a commit to a pull request with a single command. A pull request (PR) is a proposal to merge the changes on one branch into another. These steps cover the setup and the command.

1. **Confirm that Git is ready.** The plugin requires Git to be installed and configured.
2. **Check the remote.** The repository needs a remote origin configured. A remote is a hosted copy of the repository, and origin is the name of the one that the plugin's requirements call for.
3. **Authenticate the GitHub CLI.** Creating a pull request has one additional requirement: the GitHub CLI, the command-line tool known as `gh`, must be authenticated.
4. **Run the command.**

```
/commit-push-pr
```

This slash command carries out a complete workflow. It makes the commit, pushes to a feature branch, and creates the pull request, all in one step. A feature branch is a branch that holds work on a particular change.

5. **Read the PR description.** Commit Commands writes comprehensive pull request descriptions, which include summaries and test plan checklists.

For a commit alone, the plugin offers the shorter `/commit` command, which stages changes automatically and commits them with an AI-generated message.